# How to watch a 2026-07-28 cancellation with the MCP Inspector

These steps show how a tool call is cancelled on a modern Streamable HTTP connection, meaning one that uses the 2026-07-28 revision of the Model Context Protocol. They use a composable test server shipped in the MCP Inspector repository.

1. Clone the repository and build the test servers.

```bash
git clone https://github.com/modelcontextprotocol/inspector
cd inspector && npm install && npm run build
cd clients/web && npm run test-servers:build && cd ../..
```

2. From the repository root, start the cancellation server. It prints its URL on stderr.

```bash
node test-servers/build/server-composable.js --config test-servers/configs/cancellation-modern-http.json
```

3. In the Inspector's web client, open **Server Settings** and set **Protocol Era** to `modern`, which pins `2026-07-28`. The default is `legacy`. After connecting to the printed URL, confirm the negotiated era in **Connection Info** or on the badge in the **Protocol** tab's Messages header.

4. Run the `slow_task` tool, let it work for a few seconds, and click **Cancel**.

5. Switch to the terminal where the server is running. It prints how far the task had progressed when it stopped.

Do not look for a `notifications/cancelled` message in this run. On modern Streamable HTTP the Inspector cancels by shutting the SSE response stream that belongs to the cancelled request, and that closure is the signal the 2026-07-28 revision relies on.

The result does not carry over to stdio. If you inspect a server over the stdio transport, the Inspector cancels with `notifications/cancelled`, even when the negotiated era is modern.